**Reusing a saved customization and sharing it with the team**

Mei leads a front-end team. Claude wrote her a Claude Code customization that shows the git branch, and she copied its directory to `~/mods/git-branch`. Now she wants it in tomorrow's session, and three colleagues have asked for it too.

What she saved is a mod, a Claude Code plugin whose JavaScript or TypeScript functions run when events happen (v2.1.287 or later). A mod Claude wrote loads only in the session that made it, so a saved copy has to be loaded another way.

For a session she starts, Mei runs this in her shell, giving the path to the mod's directory:

```bash
claude --plugin-dir ~/mods/git-branch
```

For her colleagues, she adds the mod to a plugin marketplace, from which they can install it.